Tomas repairs commercial kitchen equipment and has the name of a bakery he knows nothing about, except that bakeries are the kind of business he serves. He is tempted to open as though he has followed the shop for years. The outreach-composer skill in Anthropic's Small Business plugin advises against that.

A hook, in the skill's terms, is something specific about the prospect that grounds the message. When no hook exists beyond category fit, meaning the prospect is merely the right type of business, the skill tells Claude to write a shorter, plainly cold message and say that it is cold. Its reasoning is that a fake-warm opener is worse than an honest cold one, because it reads as a mail merge and destroys credibility in the first line.